**What a URL connector and a desktop extension each suit**

A custom connector, which links Claude to a remote Model Context Protocol (MCP) server by its URL, is the right fit for internet-hosted services and public APIs. A desktop extension, which runs the MCP server on your own computer through the Claude desktop app, fits a different set of needs: access to local files or tools, sensitive enterprise data, and work that needs offline capability. Both apply to servers that aren't listed in the Connectors Directory.